Someone who wants to see their schedule, manage calendar events and coordinate meetings through Claude can connect the calendar where those events live. For people who keep their schedule in Google Calendar, the Claude marketplace has a listing for this purpose. Its page carries an "Add to Claude" button for setting up the connection. The listing is named Google Calendar, and its address is claude.com/marketplace/plugins/google-calendar.